HIPAA readiness is enforced per organization on the Claude API, which has two practical consequences to keep in view. Workloads that do not require it might receive `400` errors when they share the organization, so they should run in a separate one. A feature that is not HIPAA eligible also remains outside the arrangement even if its request succeeds, so protected health information (PHI) must not be sent through it.